"Prepare Claude for possible scenarios" names a technique in which a prompt contains a list of common scenarios, each matched with the response expected from the character. Its purpose is to let Claude handle diverse situations in a role-based application without breaking character. Anthropic says the list "trains" Claude, with the word in quotation marks because the sense is figurative: the preparation happens through text that the developer places in the prompt.